**Q: We like fast mode on Claude Opus 5. Can we get it through a cloud provider, or keep it by jumping to the newest models?**

Neither route is safe to assume. Fast mode for Claude Opus 5 is offered on the Claude API only, so it isn't available for that model through other platforms.

Upgrading doesn't carry it along either. Claude Opus 5.6 and Claude Sonnet 5.6 have no fast mode unless Anthropic's docs list it for them, so check there before planning around it. If you also run batch jobs, note a second gap: both 5.6 models lack 300K batch output. Their max output is 128K tokens.